Remote MCP servers don't all live at one address. Some serve everyone from a single URL, some have a known handful of endpoints such as one per region, and some give each customer a separate URL. A developer submitting a connector to Claude declares which case applies. The single address is **Universal URL**, the fixed set of labeled addresses that users pick from is **Multiple URLs**, and the user-entered address checked against a regular expression is **URL pattern**. All three choices appear in the submission portal's **Connection** step.